# True or false: five claims about Claude's web fetch tool

Web fetch is the Claude Platform tool that retrieves the full content of webpages and PDF documents. Judge each claim, then read the verdict.

**1. "Only some Claude models can fetch pages."** False. The tool is available on every model. Versions vary by platform: Microsoft Foundry deployments hosted on Azure support only `web_fetch_20250910`.

**2. "Web fetch can't run in a batch."** False. A `web_fetch` tool can be included in Message Batches API requests.

**3. "Each fetch adds a fee, and batches price it differently."** False on both counts. On the Claude API there is no per-fetch charge; fetched content that joins the conversation context is billed at standard token prices. Web fetch calls made through the Message Batches API are priced the same as those in regular Messages API requests.

**4. "A Managed Agents agent can fetch without a separate tool being added."** True, once the agent toolset is added. Web fetch is part of that toolset and is on by default. Its options are narrower than in the Messages API: the toolset's `web_fetch` entry takes `max_content_tokens` and domain lists without paths, while `max_uses`, `citations` and `cache_control` are not available.

**5. "Every version is covered by zero data retention (ZDR) with no conditions."** False. The tool is eligible for ZDR, with restrictions for Covered Models. `web_fetch_20260209` and later versions use dynamic filtering, in which Claude runs code to filter fetched content, so by default they are not eligible for Legacy ZDR or EFS ZDR. Setting `"allowed_callers": ["direct"]` on the tool turns dynamic filtering off. Website publishers might also retain request data, such as fetched URLs, under their own policies.